**`DefaultAsyncHttpxClient` and `DefaultHttpxClient` share one `auth` function**

`DefaultAsyncHttpxClient` (for `AsyncAnthropic`) and `DefaultHttpxClient` (for `Anthropic`) accept the same `auth` function, which runs on every request sent, retries included. In the Python SDK on Claude API version `2026-10-21`, it can return the key to `X-Api-Key` for a proxy that reads that header.

```python
import httpx2
from anthropic import Anthropic, DefaultHttpxClient


def send_x_api_key(request: httpx2.Request) -> httpx2.Request:
    if request.headers.get("Authorization") == f"Bearer {api_key}":
        del request.headers["Authorization"]
        request.headers["X-Api-Key"] = api_key
    return request


client = Anthropic(api_key=api_key, http_client=DefaultHttpxClient(auth=send_x_api_key))
```

For async code, use `http_client=DefaultAsyncHttpxClient(auth=send_x_api_key)`.